**Surely thinking has its own allowance, separate from my output cap? Our Go backend never used it, and I was going to leave `MaxTokens` alone for Claude Sonnet 5.6.**

It doesn't have a separate allowance. Thinking uses output tokens, and Claude Sonnet 5.6 can't turn it off, so a cap sized for the answer alone needs to go up. The field is `max_tokens`, spelled `MaxTokens` in the Go and C# SDKs and `maxTokens` in Java and PHP. At `low` effort, add about 16,000 for coding, agents and documents, or about 1,024 for classifiers, chat and support.

Two more changes belong in the same update. Start at `low` effort, the recommended level for code that used to run without thinking. Also update your response handling so that it copes with thinking blocks from Claude Sonnet 5.6.